Priya maintains a data pipeline and lets Claude Code work on it in cloud sessions. Her setup script writes a short report after each run, and teammates who read the reports keep asking which conversation produced a given change. So far she has been copying session details into each report by hand.

Claude Code already gives her script what it needs. When it runs as a cloud session, it automatically sets the environment variable `CLAUDE_CODE_REMOTE_SESSION_ID` to the ID of the current session. Priya does not assign it herself. Her script only reads the value and uses it to construct a link back to the session transcript:

```bash
echo $CLAUDE_CODE_REMOTE_SESSION_ID
```

The automatic value is a feature of cloud sessions, which is where her runs take place.